**Five points of cash EBITDA in 2026**

Five points of cash EBITDA, a profitability measure standing for earnings before interest, taxes, depreciation, and amortization, is the gain for 2026 that one CEO tied to running his company on agents built with Claude. Wain Kellum of Canto, a digital asset management firm, described the effort as midstream when he gave that number to Anthropic in a "Voice of the CEO" interview. His expectation was for meaningfully more the next year alongside continued top-line growth. In his telling, evidence appears first in the work and only afterward in the financial numbers.